The shared lab server at Mei's university reboots for maintenance while Claude is halfway through reorganizing her analysis scripts. She leaves Claude Desktop open on her desk and goes to lunch, expecting to retype the request afterwards.

She may not need to. Mei is using a Claude Desktop SSH remote session, where the Claude Code engine runs on the server. In Claude Desktop 2.42304.0 or later, if the app stays open and the engine ends during a turn (Claude's work until it finishes responding), for example while the host restarts, Claude Desktop can start a fresh engine and tell Claude to continue.

Two limits matter. Claude Desktop doesn't look first for commands that the old engine left running, so a cut-off command may be half done and Claude can start it again. It also stops after three continues or 24 hours.